**Most settings in Claude can be edited later. Is the customer-managed encryption key one of those, or am I committing when I attach it?**

You're committing. With customer-managed encryption keys (CMEK), attaching a key is a one-way step: the key moves from Not attached to In use, and no action takes it back to Not attached. The workspace (or, on Claude Enterprise, the organization) stays bound to that key. You can't remove it, replace it with another key, or return to having no key at all. Rotating the key material within the same key in your key management service (KMS) is still possible. Check that you've picked the right key and the right workspace or organization before you attach.